**Does the Zoom plugin for Claude say anything about logging in to the whiteboard server, and which addresses does that advice apply to?**

Yes. The Zoom plugin, a partner-built Claude plugin in the anthropics/knowledge-work-plugins GitHub repository, includes a Whiteboard MCP reference titled "Authentication and Identifiers — Whiteboard MCP". Its guidance applies to two endpoints:

```text
https://mcp-us.zoom.us/mcp/whiteboard/streamable
https://mcp-us.zoom.us/mcp/whiteboard/sse
```

For those endpoints, the reference describes how user OAuth and Server-to-Server OAuth behave, which part of a whiteboard link serves as the `whiteboard_id`, and what shape of response `get_a_whiteboard` returned. The file is `partner-built/zoom-plugin/skills/zoom-mcp/whiteboard/references/authentication-and-identifiers.md`.